Removing a member from a Claude Platform workspace, or editing the member's workspace role, is not possible when that person is an organization admin or an organization billing member. The way to alter such access is to change the person's organization role first. Only one adjustment skips that step, which is upgrading a billing member to Workspace Admin. The restriction lasts as long as the member holds the admin or billing role in the organization.